A market-research firm capped spending on an agent that compiles competitor reports. Midway through a long run, the developer wonders how fast the cost is climbing and how close it is to the cap.

In the Claude Console's session viewer for Claude Managed Agents (beta on the Claude API and Claude Platform on AWS), the place to look is the Inspector. This resizable side panel holds details about the session in five tabs: **Session**, **Events**, **Tools**, **Resources** and **Threads**.

The **Session** tab answers the question. It displays the session's details and metadata along with its cumulative cost over time. When the session has a budget, meaning a spend limit set on that session, the tab also shows spend against it. A Developer or Admin gets there by selecting the run at `platform.claude.com/sessions` and choosing **Session** in the Inspector.